**Sanity-checking a slide deck narration with questions**

After Claude converts a deck to text, a few questions answered from that text alone serve as a sanity check. The Claude Cookbook sends `claude-sonnet-5-5` a user message with a single `text` block and no document, using the Anthropic Python SDK. An opening line sets the role, an expert financial analyst. The converted text, held in the variable `narration`, is wrapped in `<transcript>` tags, and each query is wrapped in `<question>` tags.

```python
from anthropic import Anthropic

client = Anthropic()

question = "What percentage of q4 total revenue was the Segment business line?"
prompt = f"""You are an expert financial analyst analyzing a transcript of Twilio's earnings call.
Here is the transcript:
<transcript>
{narration}
</transcript>
Please answer the following question:
<question>
{question}
</question>"""

response = client.messages.create(
    model="claude-sonnet-5-5",
    max_tokens=8192,
    messages=[{"role": "user", "content": [{"type": "text", "text": prompt}]}],
)
```